**One script, API keys from different workspaces**

A script that starts Claude Managed Agents sessions with keys from several workspaces cannot print every Anthropic Console trace link the same way. Nothing in the session response says which workspace applies. The fix is to pair each API key with a configured value, copied from the Console URL bar, and insert it into `https://platform.claude.com/workspaces/{workspace}/agents/sessions/{session_id}`. That value is the workspace ID, or `default` for a key in the organization's Default workspace only.